For a garden-center website, a developer needs the smallest working PHP snippet that sends a customer's plant question to Claude and prints the answer on the page.

The Anthropic PHP SDK does this with `$client->messages->create(...)`, given a token limit, a list of messages and a model constant from `Anthropic\Messages\Model`. The words of the reply live in a text block inside `$message->content`, so the code searches for the block of class `\Anthropic\Messages\TextBlock`:

```php
use Anthropic\Messages\Model;

$client = new Client();

$message = $client->messages->create(
    maxTokens: 1024,
    messages: [['role' => 'user', 'content' => 'When should I prune roses?']],
    model: Model::CLAUDE_OPUS_5_6,
);

$textBlock = array_find($message->content, static fn ($block): bool => $block instanceof \Anthropic\Messages\TextBlock);
echo $textBlock?->text;
```

`array_find` picks out the text block, and its `text` property holds the answer. The `?->` operator covers a reply in which no text block was found.